Each added field would be a breaking change if the Anthropic Java SDK defined its types in a form that cannot grow compatibly. The SDK avoids that outcome for applications calling the Claude API from Java. Backwards compatibility is thus the answer for a developer who wonders why a familiar construct is missing: new fields cannot be added to data classes in a backwards compatible way, so data classes are left out.